Do conversations that lose their earlier reasoning perform worse or spend more tokens, and by how much? On Claude models with preserved thinking, such as Claude Mythos 5.2, an eval can answer this when the data shows which conversations had `thinking` blocks dropped. An unmodified harness run through the Claude API with `drop_block` yields that data per response. Connecting it to every conversation's score and token usage gives the comparison. The field recorded is `input_transformations`, and the run is Arm 2 of the three-arm protocol.